**Having Claude fill in or edit a PDF or Office file**

To get a PDF filled in or part of an Office file changed, a Claude for Government member downloads it and attaches it directly in Claude Desktop. Cowork accepts the attachment for this, and so does Chat when **Advanced file analysis** is on. Reading the file through the Microsoft 365 connector is not enough, because the connector hands Claude only the file's text. Selecting different permissions for the connector, including write permissions, does not alter that.